One clue that a failing Claude Code plugin is a mod is the wording of its error. A mod's loading problem is handled separately from errors about where `/plugin` runs, adding marketplaces or installing plugins. The messages that identify this case mention a hooks module: `hooks module did not load` or `hooks module not loaded`.